**Two workarounds that fail for an unfinished background job**

A test automation agent has a long suite running as an async tool call, which can deliver several `tool_result` blocks. Its Claude API message thread reaches the trigger for threshold compaction (beta, the `compact_20260112` edit) and returns a summary in a `compaction` block.

First the developer creates a new thread from the block and copies the call's turns after it. That thread keeps no record of running calls, so it can't accept the suite's later results.

Next he keeps the old messages before the block in the create request. Because the block has a summary, the API serves the request, but it doesn't store it as a thread, and the response gives no hint. Every continue request afterward returns a 404 error.

What works is sending the full conversation without `thread`, with the edit, until a later summarized block has no running call.